The `read:analytics` scope is the reporting permission for an Enterprise Admin API key. A key that holds it can read from two APIs:

- **Claude Enterprise Analytics API:** engagement, adoption, cost, and usage reports.
- **Usage and Cost Analytics API:** token usage and cost reports.

No second scope is needed to move from one API to the other, since both fall under `read:analytics`.